**`downtime-record.md`, `variant-manifest.md` and `floor-layout.md`**

These three files are handoff contracts in the Claude for Manufacturing plugin, each defining a data shape that a skill emits and a skill consumes. `downtime-record.md` passes from `breakdown-diagnosis` to `daily-production-report` in chain 4. `variant-manifest.md` passes from `design-space-explore` to `trade-study-report` and has no chain number assigned. `floor-layout.md`, in chain 3, is emitted by `daily-production-report` during its setup turn, stored in the plant profile, and read by every later run of that same skill.